**I switched a plugin to `required` for the whole org, refetched it, and `updated_at` is the same as before. Did my write fail?**

An unchanged timestamp doesn't indicate failure. In the Claude Enterprise Plugins API, installation settings don't touch a plugin's `updated_at`. Neither do shares, nor a change to `content_scan` alone. Confirm your write by reading `organization_installation_preference` instead.

The timestamp moves when the served version changes, when the plugin becomes pinned, and normally when a new version is stored. One exception applies to that last case: a waiting version, stored but not yet served, changes `updated_at` when it becomes the served version, not necessarily at storage time. Comparing `latest_version_id` with an earlier reading reveals such a version.